**From "make it faster" to a measurable request**

Two seconds down to under 500ms is a specific goal, and the prompt "optimize the database query to reduce response time from 2 seconds to under 500ms" states it where "make it faster" does not. Clearer direction also comes from pasting an existing API pattern or sharing a style guide, which Anthropic says serves Claude Code better than abstract requirements. In Anthropic's guide on scaling agentic coding, these practices are labeled "Use technical precision" and "Provide examples and constraints."